**Where does OpenTelemetry data go for Claude apps gateway sessions: through the gateway, or straight to our collector?**

Since Claude Code 2.1.265, it depends on whether a collector is named. When the gateway's managed settings name one in `OTEL_EXPORTER_OTLP_ENDPOINT`, gateway sessions export OpenTelemetry directly to that collector instead of sending it through the gateway's relay. Sessions without a named collector still use the relay.

The contents of some telemetry changed in 2.1.265 as well. The telemetry that Claude Desktop and Cowork send through a Claude apps gateway gained `user.email` and `user.groups`, which matches what terminal sessions send.